An office manager at a small architecture firm handles the company's Claude Team subscription. One of the architects wants to write a script that drafts project descriptions through the Anthropic API, and the manager is about to add API credit from the company card.

Before paying, the manager should know that the Team plan, like the Max and Ultra plans, includes monthly API credits. To claim them, the firm links a Claude Console organization to its plan. This step matters because API use is otherwise billed apart from a Claude plan, and the Console can ask for credit even from paying subscribers. The available credit is checked on the Console's Billing page.